**Reusable content that isn't in the instructions**

To get his recording studio scheduler's function descriptions reused between calls, a developer copied them into Claude's standing instructions as plain text. He assumed that was the only spot where C# code could mark something for reuse, and he now maintains every description twice.

The duplication is unnecessary. Prompt caching, which lets repeated prompt content be read from a cache, is switched on in the Claude C# SDK through a `CacheControl` property, and that property appears in more than one place:

- on a `TextBlockParam` in the system prompt
- on a tool definition, as `Tool.CacheControl`
- at the top level of the request, as `MessageCreateParams.CacheControl`

His descriptions can stay in the tool definitions, with `Tool.CacheControl` available right there. To confirm the result, he reads `response.Usage.CacheCreationInputTokens` and `response.Usage.CacheReadInputTokens` after a call.